**I'm new to finance org charts. At Anthropic, is corporate finance the team that sits with sales and the other business units day to day?**

No, that partnering role belongs to the other finance teams, as Alice Fong describes it in a May 2026 Anthropic article. Fong, who joined Anthropic's corporate finance and strategy team in March 2025, places corporate finance at the center of the finance organization. Teams such as go-to-market finance partner directly with the business (sales, in that case), and what they learn flows back to corporate finance. Her team then prepares the narrative for the CFO and the board: how revenue performed, what is happening to margins, how cash is being deployed, and what it means for the rest of the year.